**`MAX_WAIT_SECONDS` compared with `MAX_IDLE_SECONDS`**

`MAX_WAIT_SECONDS` and `MAX_IDLE_SECONDS` are separate constants in Anthropic's Python loop for Claude async tools on the Messages API. `MAX_WAIT_SECONDS` (600) caps how long a call to the `wait` tool is held, meaning left unanswered, and it is also passed to the tool as `max_wait_seconds`. `MAX_IDLE_SECONDS` (1800) caps how long the loop waits after Claude ends its turn while a call is running.

```python
MAX_WAIT_SECONDS = 600
MAX_IDLE_SECONDS = 1800

wait_tool = {"type": "wait_20261101", "name": "wait", "max_wait_seconds": MAX_WAIT_SECONDS}
```